**Q: What does Claude Code's security review look for? And does the GitHub version catch different things than the command?**

The `/security-review` command and the security review GitHub action in Claude Code both check the same set of common vulnerability patterns:

- **SQL injection risks:** potential vulnerabilities in database queries.
- **Cross-site scripting (XSS):** client-side script injection.
- **Authentication and authorization flaws:** issues with access control.
- **Insecure data handling:** problems with data validation and sanitization.
- **Dependency vulnerabilities:** known issues in third-party packages.

What differs is when each one runs. The command is on demand in a Claude Code session, while the action runs automatically when a pull request is opened. Neither replaces manual code review.